### `cloud session <id> is archived and cannot accept new messages`

`cloud session <id> is archived and cannot accept new messages` is the Claude Code error you get when `claude --cloud <session-id>` points at a cloud session that has been archived. A cloud session is a Claude Code session that runs on cloud infrastructure, and once archived it turns away messages sent from the terminal this way. Start a new session instead.